**When a scratch thread becomes someone else's task**

Say a question you asked Claude in your own Slack channel grew into a reproducible bug, and the fix now belongs to your teammate Marta. She can pick up where you left off without restarting the work or re-mentioning @Claude. Invite her to the channel, or, if the channel is public, send her the thread link. This works because Claude Tag lets anyone in a channel steer a session through replies in its thread.